The Elastic Cloud Serverless plugin for Claude has five workflow tools within its `platform_core_` group. They are `platform_core_generate_workflow`, `platform_core_execute_workflow`, `platform_core_resume_workflow_execution`, `platform_core_get_workflow_execution_status` and `platform_core_list_workflow_executions`. These five are separate from the seven tools that the plugin lists under the `platform_workflows_` prefix. Orchestrating workflows is one of the capabilities named in the plugin's Claude marketplace listing.